Before reinstalling Claude Code on macOS or Linux after npm's `ENOTEMPTY` failure, two things need deleting: the old package directory and any leftover temp directories beside it. Compare locations first. When the `npm error path` line points outside your current global package directory, as can happen after an nvm Node version switch, remove the directories named in the error. Otherwise run these, where `npm root -g` supplies the global directory:

```bash
rm -rf "$(npm root -g)/@anthropic-ai/claude-code"
rm -rf "$(npm root -g)/@anthropic-ai/.claude-code-"*
```

Zsh answering the last line with `no matches found` only says there were no leftovers.